In the Claude marketplace, the Verified developer tier marks plugins whose developers have had their identity verified by Anthropic. One plugin with that tier, found under both the Marketing category and the APIs category, handles creating, changing and reporting on ad campaigns. Its developer is Windsor.ai, and its name is Windsor.ai for Paid Media.